Before recommending a legal research add-on to the lawyers he supports, a legal operations manager wants a plain inventory of what it would let Claude call.

For Legal Data Hunter, the Claude marketplace listing gives that inventory. Its MCP server, the connection that exposes tools to Claude, provides seven of them:

- `search`
- `resolve_reference`
- `get_document`
- `discover_countries`
- `discover_sources`
- `get_filters`
- `report_source_issue`

The tools are listed by name only. Legal Data Hunter separately describes what users can do with the plugin: search with hybrid semantic + keyword filters, resolve loose citations such as ECLI, CELEX and case numbers, and fetch full document text. The manager can copy the seven names into his summary next to those three stated capabilities and the company's figure of 23M+ documents from 160+ jurisdictions.